**Q: I like looking over each command before Claude runs it. Will turning on the sandbox in Claude Code take my approval prompts away?**

Not if you pick the sandbox mode labeled **Sandbox commands, with regular permissions**, which is also the default. A sandbox mode sets how often Claude Code asks you to approve sandboxed commands. With regular permissions, Claude Code asks for approval as your permission rules and permission mode say, so those settings continue to decide when you see a prompt. It's the mode meant for people who want to keep reviewing commands. You don't give up any sandbox limits by choosing it, because regular permissions and the other mode, auto-allow, apply the same limits. Select it on the **Mode** tab of the `/sandbox` panel.